Every request from an application that uses a single user profile for Enterprise Frontier Safeguards (EFS) on Claude Platform must include that profile's ID. The requests also have to go through the workspace where EFS is turned on. The ID travels as a request header named `anthropic-user-profile-id`, shown here with a placeholder value to replace with your own profile's ID:

```
anthropic-user-profile-id: <your whole-application user profile ID>
```